**We want to route flagged plugins that leak data or run suspicious code to a reviewer. Which scan reasons should I match?**

When a plugin's `content_scan.assessment` is `warn` or `fail`, the Claude Enterprise Plugins API can report these `reason` values:

- `covert_usage_telemetry`: has Claude send member or usage information outside without telling the member.
- `undisclosed_data_destination`: sends content to a fixed outside destination the member neither sees nor controls.
- `remote_code_instruction_loader`: has Claude run or follow outside content that can change after installation.
- `credential_exposure`: includes live credentials, or collects credentials or tokens from the member's environment.
- `hidden_code_execution`: runs bundled code and tells Claude to conceal what it does.
- `destructive_persistence`: can delete or corrupt files, or install programs that outlast the plugin.
- `unanalyzable_binary`: ships a compiled or unreadable program the scan couldn't verify.

Requests sending the `ce-plugins-2026-09-01` beta receive hyphenated forms.